An expense tracker written in TypeScript reads café receipts through structured outputs, the Claude API feature that returns JSON matching a schema. Its parser grabs the first piece of text in the response and copies values into spreadsheet columns by position. On Claude Opus 5.6 it sometimes hits half-written JSON, and the tip occasionally lands in the tax column.

Three adjustments suit Claude Opus 5.6. First, the JSON output should come from the last `text` block, since an earlier one can contain JSON that was never finished. Second, values should be looked up by key. Optional fields can arrive in any order, and so can every field in the input of a strict tool, meaning a tool with `strict: true`. Third, calls to `client.messages.parse()` need error handling around them, because in both the TypeScript and Python SDKs that method can raise a JSON error.